The delegation tools of Claude Managed Agents (beta) are `list_agents` and `send_to_agent`. They are provided to the thread of the coordinator, the agent whose `multiagent` field declares a roster of agents to delegate to. With `list_agents` the coordinator sees that roster. With `send_to_agent` it gives a member a task or sends it a message. The coordinator receives both automatically and decides when to use them, so there is no orchestration code to write.